**Redacting a memory version in a Bedrock memory store from Go**

Redaction of a memory version in a Bedrock memory store is a POST request to the version's path with `/redact` appended: `/v1/memory_stores/{memory_store_id}/memory_versions/{memory_version_id}/redact`. Go programs that use anthropic-sdk-go send it with the beta method `client.Beta.Bedrock.MemoryStores.MemoryVersions.Redact`. The version's ID follows `ctx`, and the params type is `anthropic.BetaBedrockMemoryStoreMemoryVersionRedactParams`. The response is an `*anthropic.BetaManagedAgentsBedrockMemoryVersion`, the same type that `MemoryVersions.Get` returns.

```go
// params is an anthropic.BetaBedrockMemoryStoreMemoryVersionRedactParams
version, err := client.Beta.Bedrock.MemoryStores.MemoryVersions.Redact(ctx, memoryVersionID, params)
```